Suppose a PHP application sends Claude Opus 5.6 an arithmetic problem and wants the model to pick its own amount of reasoning, with a visible summary of that reasoning in the response. With the Anthropic PHP SDK, this takes one named argument holding an array of two keys: `type` set to `'adaptive'` and `display` set to `'summarized'`. That argument is `thinking:`, passed next to `model:`, `maxTokens:` and `messages:`.

```php
use Anthropic\Client;

$client = new Client();
$message = $client->messages->create(
    model: 'claude-opus-5-6',
    maxTokens: 16000,
    thinking: ['type' => 'adaptive', 'display' => 'summarized'],
    messages: [['role' => 'user', 'content' => 'Solve: 27 * 453']],
);
```